`roles/claude.admin` is the role you need on the Google Cloud project whose organization will use Enterprise Frontier Safeguards (EFS), a beta feature, on Claude Models on Google Cloud (Anthropic managed). The organization must also have access to EFS before setup. One more prerequisite applies if you plan to use your own encryption key: customer-managed keys have to be turned on for the organization.